Google Cloud Support takes billing questions about Claude Models on Google Cloud (Anthropic managed). In this offering, Anthropic runs the Claude API while Google Cloud handles access and billing, and the subscription is purchased in Google Cloud Marketplace. The support arrangement mirrors that division: billing sits with Google Cloud Support (https://cloud.google.com/support), alongside account and access issues, and Anthropic Support deals with models, API errors, and rate limits.